**Hiding finished dreams from the default list**

Once a dream in the Claude API's beta Dreams API has ended as `completed`, `failed`, or `canceled`, it can be taken out of view so that the default list of dreams leaves it out. Dreams are the asynchronous jobs that build a reorganized memory store from past sessions. Hiding one is called archiving, and the Archive a Dream operation does it:

```
POST /v1/dreams/{dream_id}/archive
```